Custom effects, AI processing and recording call for full control over video frames, so that they can be processed, filtered or recorded. The Zoom Video SDK for Windows offers this by handing frames to your own `IZoomVideoSDKRawDataPipeDelegate` through `onRawDataFrameReceived(YUVRawDataI420*)`. The cost is that converting YUV to RGB and rendering become your job. Frames start flowing after `subscribe(resolution, delegate)` is called on the `IZoomVideoSDKRawDataPipe` that `GetVideoPipe()` returns. The Zoom plugin's singleton hierarchy guide calls this path the Raw Data Pipe.